**Requirements for a Safety Case intake tool (EFS on Google Cloud)**

*Background.* Our platform serves Claude to end customers with Enterprise Frontier Safeguards (EFS), a beta feature, on Claude Models on Google Cloud (Google managed). When automated review finds possible misuse, a Safety Case file is placed in our Cloud Storage bucket. The tool turns each case into a ticket and files the reviewer's answer.

*R1. Source of cases.* Read from `gs://YOUR_BUCKET/review-cases/`. Do not insert an organization ID into the path, since paths on this platform have none.

*R2. ID handling.* Take the case's `id` as given. It is a UUID. Validation must not demand an `rvc_` prefix, because IDs here don't start with it.

*R3. Due date.* Each ticket shows a deadline of 7 calendar days. Weekends count. Anthropic may take action on a case left unanswered past that point.

*R4. Submitting a response.* After the reviewer investigates, write the response file to the bucket that holds the case, at `gs://YOUR_BUCKET/review-responses/CASE_ID.json`, substituting the `id` for `CASE_ID`.

*R5. No API dependency.* The Safety Cases API isn't available on this platform, so cases and responses move as files in the bucket.

*Note for implementers.* Most EFS guidance is written for Claude Platform, and R1, R2 and R5 are the three places where Safety Case handling on Google Cloud departs from it. One more translation applies when reading that guidance: where it uses a workspace to divide EFS traffic from other traffic, our dividing line is the Google Cloud project.